For a recorded talk on what distinguishes basic use of Claude Code from real leverage with it, the Code with Claude London listings include one that can be watched. Its page sits at claude.com/code-with-claude/session/ldn-beyond-the-basics-with-claude-code, where "ldn" marks it as a London session, and it offers a "Watch recording" option. The session's title is "Beyond the basics with Claude Code."